**Rotation, refresh and scopes for MCP tokens**

Keeping a token out of the code is only part of handling credentials for a Model Context Protocol (MCP) server in a Claude Code plugin. Developers are also advised to rotate their tokens on a regular basis, to build in token refresh, and to write down which scopes the tokens need. This advice closes the token management list in "MCP Server Types: Deep Dive", the server types reference that belongs to the plugin-dev toolkit's mcp-integration skill.